A learner building the command-line Model Context Protocol (MCP) chatbot in Claude Academy's course "Building with the Claude API" needs code to start from and may want a finished version to compare against. Each need has its own download at the end of the setup lesson. For checking work, the completed project is `cli_project_COMPLETE.zip`. For starting out, the file to download and extract is `cli_project.zip`, which comes with a README containing setup instructions and serves as the base for the later MCP lessons.